**Q: For a multi-page report, the research-agent `pdf` skill sticks with reportlab's canvas and positions every string by coordinates, doesn't it?**

No. For multiple pages, the `pdf` skill in Anthropic's claude-agent-sdk-demos repository uses Platypus (`reportlab.platypus`). You fill a list called `story` with `Paragraph`, `Spacer` and `PageBreak` elements and hand it to a `SimpleDocTemplate`:

```python
from reportlab.lib.pagesizes import letter
from reportlab.platypus import SimpleDocTemplate, Paragraph, Spacer, PageBreak
from reportlab.lib.styles import getSampleStyleSheet

doc = SimpleDocTemplate("report.pdf", pagesize=letter)
styles = getSampleStyleSheet()
story = []

story.append(Paragraph("Report Title", styles['Title']))
story.append(Spacer(1, 12))
story.append(Paragraph("This is the body of the report. " * 20, styles['Normal']))
story.append(PageBreak())

story.append(Paragraph("Page 2", styles['Heading1']))
story.append(Paragraph("Content for page 2", styles['Normal']))

doc.build(story)
```

Styles such as `'Title'`, `'Normal'` and `'Heading1'` come from `getSampleStyleSheet()`, and `doc.build(story)` produces `report.pdf`. The canvas appears in the skill's basic PDF creation example.